The Claude Files API fits workloads where many questions target one document. A file such as `contract.pdf` is uploaded a single time and receives a file ID. Every later Messages API request places that same ID in the `file_id` field of a document block, which avoids uploading the PDF again. In Python:

```python
uploaded = client.files.upload(
    file=("contract.pdf", open("contract.pdf", "rb"), "application/pdf"),
)

# Reused in each client.messages.create(...) request
doc_block = {"type": "document", "source": {"type": "file", "file_id": uploaded.id}}
```

Uploading is free, while content used in messages is billed as input tokens. The feature is not available on Amazon Bedrock or Google Vertex AI.